**Q: I'm about to turn on 30-day retention for a Workspace in the Claude Console and a dialog wants me to accept terms. What am I agreeing to, exactly?**

By accepting, you acknowledge two things: that Section F of the Service Specific Terms applies to this Workspace, and that it supplements your organization's agreement with Anthropic.

The dialog appears when an Admin, Owner, or Primary Owner of a zero data retention organization on the Claude API selects "Standard data retention (30-day retention)" for a Workspace and clicks "Save." Acceptance is the step that activates the change, since retention turns on for the Workspace only after the terms are accepted. Review them in the dialog before you confirm.